A platform engineer named Tobias runs an internal tool built on the Agent SDK, while his teammates also change models by hand in Claude Code. He wants a guard script to tell requests sent by a program apart from commands a person typed.

The `source` field in the input of a `PreModelSwitch` hook gives him that. This Claude Code hook event, available from v2.1.251, fires before a requested model switch, and `source` takes one of three values:

- `"command"`: a request such as `/model <name>`, the Model setting in `/config`, or turning on fast mode
- `"picker"`: a model picker
- `"sdk"`: a `set_model` request, or a model change inside an `apply_flag_settings` request, sent by an Agent SDK host or Remote Control

Tobias can branch on `"sdk"`, remembering that the same value also covers Remote Control, so it does not single out his own tool.